**What counts as a passing test in cwc-long-running-agents?**

The example CLAUDE.md in Anthropic's anthropics/cwc-long-running-agents repository has a rule called "Proof before passing". Under it, Claude may treat a test as "passing" only after three steps:

1. Run the test against the live app, with a Playwright screenshot or equivalent.
2. Open the resulting screenshot or console log with the Read tool.
3. Confirm that it shows what it should.

Producing a screenshot is therefore only the first step. Claude also has to open the evidence and check its content before the test counts.